**My orchestrator spawned lots of short-lived subagents, and `tools/list` traffic was huge. Why did it scale so badly under MCP sessions?**

SEP-2567, the Model Context Protocol proposal created on 2026-03-11, described exactly this. While sessions existed, any server might return a session-specific tool list, and the client could not know in advance which servers did. It could not skip the call, so every subagent had to call `tools/list` on every server, every time, even if nothing had changed since the orchestrator first connected. The total was `O(subagents × servers)` calls, growing with the product of the two counts. For an orchestrator launching many short-lived subagents, SEP-2567 noted that this overhead can exceed the protocol traffic of the actual tool calls.